**A prompt on every search in older Claude Desktop versions**

In older releases of Claude Desktop on third-party (3P), users had to approve every built-in web search, one at a time, unless an administrator had allowed the tool. Allowing it meant giving the `websearch` entry in `managedMcpServers` the policy `"toolPolicy": { "web_search": "allow" }`. An entry without that setting prompted on each search. This behavior applied to versions before Claude Desktop 19.9903.0.